**Worked example: four flagged rows in a plant dataset**

The rows below use made-up values to show how the data-consolidate skill of Claude for Manufacturing treats suspect records after joining a plant's data.

**A sales order line of -40.** Suppose the plant runs NetSuite and all of its sales order lines are negative, which is how NetSuite records stock leaving. The row is flagged `sign_convention`, `qty` becomes 40, and -40 is preserved in `qty_verbatim`. The figures block states the rule once for NetSuite, and demand never totals below zero. An Infor M3 row could not raise this flag, because M3 writes these quantities positive. Had the lines been a blend of signs, `mixed_sign` would apply: no sign altered and no total for that record type until the plant says what the signs mean.

**A stoppage starting 10:20 and ending 09:50.** On `downtime_events` this is `end_before_start`. It remains an event, but its minutes leave all minutes totals and the minutes ranking, with the exclusion noted on the row.

**A stoppage from 13:00 to 13:30 with a stated 45 minutes.** The gap exceeds one minute, so `duration_mismatch` fires. Both 30 and 45 are displayed, and the minutes are withheld until the plant picks the correct one.

**A nonconformance report (NCR) naming `AX-4471-B`.** The production work order it cites holds `PN-4471-B` in the ERP. The `ncrs` row gets `ncr_part_differs`, both parts are shown, and the NCR's label is not trusted for same-part history. If the NCR also predated that work order's first recorded output, `ncr_dated_before_wo` would be added, both dates shown, and the NCR not used to date the defect.